Suppose Rafael, who maintains internal tools at a publishing house, is inspecting a job meant for his company's own machines and wants to know which session it belongs to. The answer lies in `BetaSessionWorkData`, an object in the Claude API's beta Environments reference. It is the work data used when a work item represents a session that needs to be executed in a self-hosted environment. The object has two fields: `type`, which is `"session"`, and `id`, a string holding the session identifier.

```json
{"type": "session", "id": "session_..."}
```

Rafael checks `type` to confirm that the work data describes a session, then reads `id`, which has the form `session_...`, to identify that session.